# Adding a version to a skill and listing its versions in Python

One path, /v1/skills/{skill_id}/versions, serves two jobs in the Anthropic Python SDK. A POST to it adds a version to the skill and yields a `BetaSkillVersion`. A GET to it lists that skill's versions and yields a `SyncPageCursor[BetaSkillVersion]`. Both beta operations need the skill's ID as their first argument, and they are exposed as `client.beta.skills.versions.create(skill_id, **params)` for the POST and `client.beta.skills.versions.list(skill_id, **params)` for the GET.

```python
# client is the SDK client
added = client.beta.skills.versions.create(skill_id, **create_params)   # POST
versions = client.beta.skills.versions.list(skill_id, **list_params)    # GET
```